To have a Zoom chat message show up as coming from a real, authenticated person, an integration authenticates with User OAuth, using the `authorization_code` flow, and calls endpoints in the `/v2/chat/users/...` family. According to the Zoom plugin's `build-zoom-team-chat-app` skill, in Anthropic's knowledge-work-plugins repository, this user-level route is the Team Chat API, one of two integration types that Zoom Team Chat offers.